# Pull request description: add a changelog agent on Claude Managed Agents

**Summary.** This PR introduces a hosted agent that reads our repository and writes a changelog file. Claude Managed Agents runs the agent loop, and each run is a session.

**Definitions as files.** The agent lives in `agents/changelog.md` and its sandbox configuration in `environments/changelog.yaml`. Keeping them as files makes both version-controlled, and `ant apply` (requires `ant` 2.18.0 or newer) syncs them to the platform:

```sh
ant apply --dry-run -v agents/changelog.md environments/changelog.yaml
ant apply agents/changelog.md environments/changelog.yaml
```

The dry run prints the plan and changes nothing. The second command asks, then creates, and it is rerun after any edit. Both files are named explicitly, because passing `.` or a directory would also create anything else in the repo that looks like a resource.

**Why `claude-lock.json` is in the diff.** The sync recorded the agent and environment IDs there. Please don't delete it, or the next apply will create duplicates.

**Runtime notes for reviewers.**

- A wrong repo mount fails at session creation. Resources are resolved at that point, so the mistake appears before tokens are spent.
- A successful creation is not treated as proof of a running sandbox, since creating the session does not provision one by itself.
- The changelog lands with the session's other artifacts in `/mnt/session/outputs/`. We locate it by scoping the file listing to the session:

```
files.list({scope_id: session.id, ...})
```